An upgrade of the Claude for Healthcare plugin wipes the directory where the plugin is installed, since that directory is a versioned cache. Any file saved there would be lost with it. For this reason the conventions in anthropics/healthcare, kept in `plugins/healthcare/CLAUDE.md`, say never to write under the plugin install path, and they direct local data to `~/.claude/data/healthcare/<component-name>/`.